When a customer requires an 8D report, its format is contractual, so a generic stand-in that merely looks right does more harm than openly admitting the template is missing. Claude therefore builds each template's structure from a single real example supplied by the plant. There is no pressure to supply everything at once: a plant with no trade study behind it would have no cause to hand over a trade study memo on the first day, and Claude is told to say so honestly and let it be deferred. This guidance is in the templates group of the Claude for Manufacturing plugin's `onboarding` skill.